# Questions and answers: unexpected results when listing Claude Academy enrollments

These answers concern `GET /v1/organizations/academy/enrollments`, the Admin API endpoint that Claude Enterprise organizations use to list members' course enrollments.

**Why did I get only 20 records?**
That is the default page size. Raise `limit` to as much as 1,000, then keep requesting pages. Pass each response's `next_page` value in the `page` parameter, leave the filters and order unchanged, and finish once `next_page` comes back `null`.

**Why do the newest enrollments come first?**
The defaults are `order_by=created_at` and `order=desc`. The alternatives are `updated_at` and `asc`.

**What does a time filter require?**
All four filters (`updated_at[gte]`, `updated_at[gt]`, `updated_at[lte]` and `updated_at[lt]`) need `order_by=updated_at` and a timestamp that has a time zone, for example `2026-10-08T18:04:10Z`.

**Why is a record older than my start time?**
The `gte` and `gt` filters may include enrollments whose last change came slightly before the time you sent. This is expected behavior.

**A member says she took a course. Why isn't it listed?**
It may count toward her personal account or another organization. An enrollment made on Claude Academy counts wherever she was signed in when she enrolled. A course brought from Skilljar, the former course site, counts wherever she was signed in the first time she brought courses over. Whichever event happened first decides. She can move an enrollment from a personal account to your organization, after which it counts for you.

**Can more Skilljar courses appear later?**
Yes. If any of the courses first brought over counts toward your organization, later arrivals from Skilljar can too.

**Why would a record disappear?**
Enrollments are deleted when a member deletes their Claude account or their Claude Academy data, and the list covers current members only.